# Code Walkthrough: A Cache Monitor for a Claude API Loop

This Python helper works on request and response bodies held as dictionaries. It watches prompt caching, which bills a repeated prefix at the model's cache-read rate.

```python
def add_diagnostics(body, previous):
    body["diagnostics"] = {
        "previous_message_id": previous["id"] if previous else None
    }
    return body

def report(response):
    usage = response["usage"]
    print("read   ", usage["cache_read_input_tokens"])
    print("write  ", usage["cache_creation_input_tokens"])
    print("regular", usage["input_tokens"])
    print("diverged", response.get("diagnostics"))
```

**`report`.** Run it after each prompt-assembly change, because usage is the evidence that caching works. Once the loop is warm, reads should dominate regular input and writes should cover roughly one turn, not the whole conversation. Two unhealthy-looking cases are not bugs and cannot be fixed: input made up mostly of unique per-request payload, and misses caused by concurrent batches.

**`add_diagnostics`.** Cache diagnostics needs the object on every request. The first carries `null` (`None` in Python), and each later one carries the preceding response's `id`. The response then says where the two requests diverged, so no payloads have to be logged. Reach for it first on platforms that offer it, and compare payloads by diff on the others.

**Reading the result.** Match the divergence against the common mid-task breakers:

- dynamic content above a breakpoint (the marker that ends a cached prefix)
- a structured-output format that was set or changed
- a switch of `speed`
- a task budget altered mid-task
- context editing, which breaks the cache on every pass

When the divergence lies in `tools` because the agent gains or loses a tool, stop rewriting the array. On models that support them, `tool_addition` and `tool_removal` blocks change the tool set by appending, and the cached prefix is kept.